**I pinned Opus 4.8 on Bedrock, so why can my team pick Opus 4.7 in Claude Code?**

*I thought pinning meant that only my version would show up in the menu.*

On Amazon Bedrock and Google Cloud's Agent Platform, Claude Code's `/model` picker can list versions older than the one you pin with an `ANTHROPIC_DEFAULT_*_MODEL` variable. With `us.anthropic.claude-opus-4-8` pinned on Bedrock, users on Claude Code v2.1.345 or later can also select **Opus 4.7** or **Opus 4.6 (1M context)**. The list can include versions you haven't enabled with your provider.

Newer versions are treated differently. By default the picker hides the row for each newer version of the pinned model, unless the session is using that version or started on it. Hiding the older rows takes the `modelPicker` key in managed settings.